`--pseudo_aligner`, `--skip_alignment` and `--skip_trimming` are common nf-core/rnaseq parameters described in the version 3.22.2 reference of the nextflow-development skill, part of Anthropic's Bio-Research plugin. `--pseudo_aligner` has no default and is set to `salmon` for pseudo-alignment only. `--skip_alignment` defaults to false and runs pseudo-alignment only. `--skip_trimming` also defaults to false, and it skips adapter trimming.

```bash
--pseudo_aligner salmon
```